Two Haiku IDs, `claude-haiku-4-5-20251001` and `claude-haiku-5-5`, can be traced, as can four Sonnet IDs: `claude-sonnet-4-6`, `claude-sonnet-5`, `claude-sonnet-5-5`, and `claude-sonnet-5-6`. Seven Opus IDs qualify: `claude-opus-4-5-20251101`, `claude-opus-4-6`, `claude-opus-4-7`, `claude-opus-4-8`, `claude-opus-5`, `claude-opus-5-5`, and `claude-opus-5-6`. So do `claude-mythos-preview`, `claude-mythos-5`, `claude-mythos-5-1`, `claude-mythos-5-2`, `claude-fable-5`, `claude-fable-5-1`, and `claude-fable-5-2`. Together these make up the supported models for OpenTelemetry tracing with the Claude API and the Anthropic SDK.